**Nine kinds of environment change in the compliance feed**

An environment edit can touch its name, description, visibility scope, networking settings, metadata, init script, environment variables, packages to install, or the products allowed to start new sessions. The Claude Compliance API gives each of these nine its own `type` value: `name`, `description`, `visibility`, `network`, `metadata`, `init_script`, `environment_variables`, `packages` and `products`. Code that reads `GET /v1/compliance/activities` finds these typed entries inside the `updates` array of an `environment_updated` activity.